An operations vice president will have to approve an agent for invoice matching, and she asks the project team what exactly she will be judging.

Anthropic's forward deployed engineering (FDE) playbook (December 7, 2026) calls this the acceptance criteria: everything the approvers will judge the agent on. They cover:

- Accuracy targets: how they are measured, including sampling coverage and regression testing.
- Critical errors: mistakes the agent must never make or that must always be caught.
- Human-in-the-loop checkpoints: guardrails on high-risk or irreversible actions.
- Entitlements: what the agent can read, what it can write to, and what stays human-only.
- Interaction: how the agent is triggered, where users see its output, and how they escalate or override it.
- Business metrics: leading and lagging measures, and how each will be baselined.